# How to label citations from Claude Messages API text blocks

In a Claude Messages API response, a `text` block holds a `text` string and a `citations` field that is either an array or null. To show readers where a statement came from, branch on each citation's `type`.

**Step 1: Expect the type that matches the cited document.** A PDF is cited with `page_location`, plain text with `char_location`, and a content document with `content_block_location`.

**Step 2: Read the shared fields.** All three document citation types include `cited_text`, `document_index`, `document_title` and `file_id`. The title and the file ID can each be null.

**Step 3: Read the range.** Every document type names its start and end differently, as the code shows.

**Step 4: Handle the two search types.** A `web_search_result_location` citation has `cited_text`, `encrypted_index`, `url` and a nullable `title` of at most 512 characters. A `search_result_location` citation has `cited_text`, `search_result_index`, `source`, a nullable `title`, `start_block_index` and `end_block_index`.

This Python function works on the parsed JSON of a block:

```python
RANGES = {
    "char_location": ("start_char_index", "end_char_index"),
    "page_location": ("start_page_number", "end_page_number"),
    "content_block_location": ("start_block_index", "end_block_index"),
}

def labels(block):
    for c in block.get("citations") or []:
        if c["type"] in RANGES:
            start, end = RANGES[c["type"]]
            name = c["document_title"] or f"document {c['document_index']}"
            yield f"{name}: {c[start]} to {c[end]}"
        elif c["type"] == "web_search_result_location":
            yield c["title"] or c["url"]
        elif c["type"] == "search_result_location":
            yield c["title"] or c["source"]
```

The `or []` guard covers blocks whose `citations` is null. Block indexes appear in both `content_block_location` and `search_result_location`, so checking for `start_block_index` alone cannot tell those two apart; the `type` value can.